**What Remote handles for a company with staff abroad**

Tomás founded a translation agency and is hiring people in several countries. A friend mentioned a company called Remote, and while browsing the Claude marketplace on claude.com he finds its connector. Before going further, he wants to know what this company actually does.

Remote's listing in the Claude marketplace answers in one line: Remote operates global employment. The listing breaks that into six areas: contracts, payroll, compliance, legal entities, org structure (how a company's teams and roles are arranged), and time off. These are Remote's own terms for its business, as given in the listing. For Tomás, they also mark out what the Remote connector reaches, because the listing says Remote MCP, Remote's connection for AI tools, gives access to that same infrastructure of contracts, pay, compliance, entities, structure and leave.